To find out what causes friction when teams try to move much faster with AI, DoorDash gave a couple of handpicked teams a stretch goal and treated the attempt in a blameless way. The target was finishing projects in 3 to 5x less time, and the aim was to get as much effort and as many learnings about hurdles as possible. Andy Fang, the DoorDash co-founder who posed the challenge, explained it to Claude Code creator Boris Cherny in their Office Hours interview.